**Q: Has anyone at Pacific Community Ventures said how sharing worker feedback has gone for the business owners who receive it?**

Sachi Shenoy, Chief Data Officer at Pacific Community Ventures (PCV), addressed this in Anthropic's customer case study. Her words were: "Being able to share that feedback back with business owners has been game-changing for them." The feedback she meant is the anonymized worker responses that PCV, a mission-driven community lender, gathers through AIKKA, its voice survey tool built with Claude. PCV strips out names and packages the responses into feedback loops around retention and satisfaction for the owners, most of whom have no HR team. The description "game-changing" is Shenoy's own assessment of the effect on those owners.